A gym's membership assistant runs on `claude-opus-5-6` through the Claude Messages API. When someone says "sign me up and put me in Thursday's spin class," the reply often holds both tool requests together, though the class booking needs a member record that doesn't exist yet.

Several tool requests in one assistant turn are called parallel tool use, which is on by default in the Messages API. A single sentence in the system prompt steers Claude away from grouping steps that rely on each other:

```text
Only batch tool calls that are independent of each other.
```

The instruction reduces how often dependent calls share a turn, so the code should still handle the ones that do. If the gym's code skips the booking call, it still returns a `tool_result` for that call with `is_error: true`.